Porting code that inspects a session's attached resources in Claude Managed Agents (beta) means changing the method's spelling while the endpoint stays the same. The Python version is:

```python
listed = client.beta.sessions.resources.list(session.id)
for entry in listed.data:
    print(entry.id, entry.type)
```

TypeScript and Ruby share the method name `client.beta.sessions.resources.list()`. PHP code uses `$client->beta->sessions->resources->list()`, Java and Rust code uses `client.beta().sessions().resources().list()`, Go and C# code uses `client.Beta.Sessions.Resources.List()`, and a shell uses `ant beta:sessions:resources list`. All of them correspond to `GET /v1/sessions/{session_id}/resources`.